**Q: How do I match up the start and end of an enforcement action on a user profile using Claude API webhooks?**

Use `enforcement_action_id`, which appears in both relevant types of the Claude API's beta webhooks. `BetaWebhookUserProfileEnforcementActionOpenedEventData` has the `type` value `user_profile.enforcement_action_opened`, and `BetaWebhookUserProfileEnforcementActionResolvedEventData` has `user_profile.enforcement_action_resolved`. They report an enforcement action being opened and resolved, respectively.

```json
{
  "type": "user_profile.enforcement_action_opened",
  "enforcement_action_id": "enac_...",
  "organization_id": "...",
  "user_profile_id": "...",
  "id": "..."
}
```

The `enac_...` value identifies the action, while `user_profile_id` names the profile that the action is on. Both types also include `organization_id` and the deprecated `id`. Neither has a `workspace_id`.